A greenhouse supplier's planting advisor was prototyped on the first-party Claude API with speedier output, a server-handled backup model and insight into cache misses. The developer assumed all three would carry over to Claude Platform on AWS, since Anthropic operates it with same-day parity. Each needs separate handling.

Fast mode is not supported on Claude Platform on AWS, so the advisor cannot use it there.

Server-side `fallbacks` are unconfirmed, meaning not verified either way, because their docs page does not name the platform. The recommended route is the SDK middleware, so the developer moves the backup behavior there.

Cache diagnostics, which a request opts into with the `diagnostics` object and no beta header, are unconfirmed for the same reason. The developer tests them on Claude Platform on AWS before any dashboard or alert depends on them.